# How to work with background sessions after Claude Code 2.1.290

These steps describe background work in Claude Code, Anthropic's agentic coding tool, as changed by releases 2.1.288 through 2.1.290.

1. **Find the session.** In the agents view, press Ctrl+F to find a session by name, or Alt+↑/↓ to jump between groups. Both shortcuts arrived in 2.1.288, and both, along with rename, can be rebound in keybindings.json.

2. **Change a busy session without waiting.** From `claude agents`, send `/model`, `/effort` or `/rename` to a busy background session. Since 2.1.290 these apply right away and without a confirmation. Before that release they applied when the turn ended.

3. **Expect scheduled sessions to keep running.** A background session waiting on a scheduled wakeup (`/loop`) is left running through updates and low memory as of 2.1.290. The reason given in the changelog is that being restarted or shut down could silently lose the wakeup.

4. **Check whether a time limit applies.** Release 2.1.288 confined the background command time limit to unattended sessions: `-p`, Agent SDK, CI and cloud. A terminal, desktop app or VS Code session has no such limit.

5. **Read the right teammate field.** In Agent results from 2.1.290 on, an in-process teammate's `agent_id` holds its agent ID, and its `name@team` address stays in `teammate_id`. TeammateIdle hooks no longer fire from a teammate's subagents or forks. Release 2.1.289 had already added `agent.spawn` for teammates, one agent id across plugin hook events, and idle and waiting states in `$.agent.list()`.